A logistics company has asked its lone backend engineer, Hana, to move a Zoom chat integration from a prototype into real use by dispatchers. She is unsure whether the app itself should handle encrypted connections or whether something should stand in front of it.

The team-chat skill of the partner-built Zoom plugin, found in Anthropic's knowledge-work-plugins repository, gives a recommendation for production deployments of Team Chat or Chatbot integrations: "Run behind a reverse proxy (TLS termination)." A reverse proxy is a server that receives incoming requests and passes them on to the app. TLS termination means that the encrypted connection ends at that proxy.

This fits with the skill's basic requirement that Zoom can reach the webhook endpoint over public HTTPS. Hana points the public address at the proxy, lets it terminate TLS, and runs her app behind it. The proxy is recommended, while public HTTPS is required.